**I'm new to managing Claude Tag with Terraform. When I read a Slack channel, I can see its settings, but can I also tell where each value was set? I'd like to know whether it's the channel or something above it.**

Yes. The `anthropic_beta_claude_tag_slack_channel` data source in the Anthropic Terraform provider has a read-only `sources` block for this purpose. It contains one member for each setting: `enabled`, `environment_id`, `guest_policy`, `instructions`, `model` and `reply_mode`. Each member names the settings level (or, for `instructions`, the levels) that the matching value in `settings` comes from. To see values inherited from above, set `include_inherited` to `true`. Then `settings` holds what applies in the channel after the higher levels are taken into account, and every member of `sources` names the level behind its value.